**Project files on a remote control machine**

Remote control connects a machine to Claude Science over HTTPS with one command. When that machine runs Linux and you're chatting inside a project, Claude can copy files uploaded to the project onto the machine. Code running there can then use those files. Both conditions matter: the chat belongs to the project, and the connected machine is a Linux one.